# Checklist: refreshing logs and monitoring for the December 2026 Ruby SDK releases

Use this list when a Ruby application's logging predates version 2.21.0 of the Anthropic Ruby SDK.

**Webhook logs**

- [ ] Record the named resource ID from event data, such as `session_id`. Version 2.21.0 (2026-12-14) added these IDs.
- [ ] Replace reads of `data.id`, which that release deprecated.

**Traces**

- [ ] Add the refusal category to trace views. The client began putting it on OpenTelemetry spans, the records of individual traced operations, in 2.21.0.

**API error alerts**

- [ ] Add `mcp_server_name_invalid`, new in 2.21.0. MCP stands for Model Context Protocol.
- [ ] Add the three codes from 2.23.0 (2026-12-18): `schema_compilation_rate_limit_exceeded`, `organization_media_urls_disabled` and `organization_mcp_servers_disabled`.
- [ ] Add `cmek_not_approved` to alerts on message creation, where 2.24.0 (2026-12-21) introduced it.

**Administrative records**

- [ ] Include automatic approvals of spend-limit increases, which the API started reporting with 2.21.0.
- [ ] If you export Project tag keys, include `allow_on_chats_and_sessions`, added to them in that same version.

The webhook, trace and administrative items all trace back to 2.21.0. The five error codes came in across three releases, so 2.24.0 is the first version that includes all of them.